Booking a table at a board-game café can take Claude several rounds: check seating, check the game shelf, then answer. The café's developer wrote the loop that runs those lookups himself, and customers see nothing until the last round ends.

The Claude API pattern for this in the TypeScript SDK is the Streaming Manual Loop, which combines `stream()` with `finalMessage()` in a tool-use loop. Each round streams text for display, then takes the complete message to decide what happens next.

```typescript
while (true) {
  const stream = client.messages.stream({
    model: "claude-opus-5-6",
    max_tokens: 64000,
    messages,
    // plus the café's tool definitions
  });
  stream.on("text", (delta) => process.stdout.write(delta));

  const message = await stream.finalMessage();
  if (message.stop_reason !== "tool_use") break;
  // run the requested tools and extend messages
}
```

A developer who doesn't need a hand-written loop can instead use the SDK's tool runner with `stream: true`.